Theo's trivia app checks players' disputed answers by sending a request to the Claude Messages API with web search available. His prompt ends with "please search no more than three times," and he would prefer a real setting to a polite sentence.

The `web_search_20250305` tool offers one in its optional `max_uses` field. It sets the maximum number of times the tool can be used in the API request. The value is a number or null, and its minimum is 1, so 0 is not a valid setting. Theo moves the limit from the prompt into the tool's entry in the `tools` array:

```json
{
  "type": "web_search_20250305",
  "name": "web_search",
  "max_uses": 3
}
```

The cap covers the API request that carries it, so Theo includes it in every request that he wants limited.